A value such as `"\u0001S:<key>"` inside the embedded data of a hillclimb `report.html` is a placeholder for a longer string. Claude Platform's hillclimb eval report tooling keeps a single copy of any string that is at least 1 KB and recurs across transcripts, and `hc-adapt.js` swaps the real text back in when the report loads. The key-to-string map holding those single copies is `strtab`, which belongs to the embed alone and is absent from `state.json`.